# Checking before acting in Zoom Meeting SDK Linux bots

The high-level scenarios guide for Meeting SDK Linux, included in the partner-built Zoom plugin in anthropics/knowledge-work-plugins, shows three forms of guard: testing a return code, testing a capability, and testing a pointer.

The return-code form appears in video recording. To stay flexible across SDK versions, the bot does not assume a resolution. It walks through `ZoomSDKResolution_1080P`, `ZoomSDKResolution_720P` and `ZoomSDKResolution_360P` in that order, passing each to `setRawDataResolution(res)` on its video renderer, and leaves the loop at the first `SDKERR_SUCCESS`. The highest resolution is thus attempted first, with a graceful fallback.

Chat illustrates the capability form. According to the guide, only some SDK versions offer in-meeting chat. A bot posting AI insights obtains `meeting_service->GetMeetingChatController()`, verifies that the result is not null, asks `CanSendChat()`, and calls `SendChatTo(...)` only when both checks pass.

Pointer checks run through Scenario 4, the Monitoring & Quality Bot, which watches meeting quality metrics and alerts on issues. It takes `meeting_info` from `meeting_service->GetMeetingInfo()` and runs `check_quality` on a GLib timeout every 10 seconds. Neither statistics pointer is read until it is known to be non-null. Packet loss above 5% raises one alert, and a frame rate under 15 fps raises another.

```cpp
gboolean check_quality(gpointer data) {
    auto* audio_stats = meeting_info->GetAudioStatistics();
    if (audio_stats) {
        int jitter = audio_stats->jitter;
        int packet_loss = audio_stats->packet_loss_percent;

        if (packet_loss > 5) {
            alert("High packet loss: " + std::to_string(packet_loss) + "%");
        }
    }

    auto* video_stats = meeting_info->GetVideoStatistics();
    if (video_stats) {
        int fps = video_stats->fps;
        int resolution_width = video_stats->width;

        if (fps < 15) {
            alert("Low FPS: " + std::to_string(fps));
        }
    }

    return TRUE;  // Continue polling
}

g_timeout_add_seconds(10, check_quality, nullptr);
```